**When an objective disappears after a fatal error**

Lucía, a bioinformatics researcher, gave Claude Code a standing objective of getting her sequencing pipeline's tests to pass, then left for lunch. On her return the objective was gone, and a notice was on screen after a turn had died because her credit balance ran out.

She had set the objective with the `/goal` command, and the clearing was intended. In Claude Code 2.1.234 (August 17, 2026), `/goal` began clearing itself with a notice when a turn dies on an unrecoverable error, instead of staying armed as it did before. The examples given for such errors were revoked auth, an exhausted credit balance and a context overflow.

Because the goal is no longer active, Lucía first resolves the underlying problem, here the credit balance, and then sets the goal again with `/goal`.